**Design note: network rules for the web tools in Claude Desktop on third-party (3P)**

Two separate controls are easy to confuse: Claude Desktop's `allowedEgressHosts` allowlist and the organization's perimeter firewall and proxy. They affect the two built-in web tools differently.

**Web Fetch**, which retrieves the contents of a specific URL, depends on the egress allowlist, or on your own MCP server if you route Web Fetch through it. **Web Search**, which returns ranked results for a query, depends on the inference provider. `allowedEgressHosts` places no limit on it, whether the provider runs the search or the built-in `websearch` server does. For the agent to fetch the pages that a search finds, their hosts must be added to `allowedEgressHosts`, or public pages must be opened to Web Fetch.

At the perimeter, the required hosts depend on who runs the search:

| Search setup | Host to allow |
| - | - |
| Provider-side search | None beyond the inference endpoint |
| Built-in, Brave | `api.search.brave.com` |
| Image search with Brave | Also `imgs.search.brave.com` |
| Built-in, Tavily | `api.tavily.com` |
| Built-in, Exa | `api.exa.ai` |
| Built-in, custom | The host of `customUrl` |

The custom row covers a search server that the organization runs. Its `websearch` entry in `managedMcpServers` sets `"provider": "custom"` and the server's address, for example `"customUrl": "https://search.internal.example.com/v1/search"`, along with a `headersHelper` executable that outputs whichever header the server expects. In that example the host to allow is `search.internal.example.com`.

Administrators can find these hosts in the **Egress** section of the in-app configuration window.